A streak or list kept in a widget that Claude made for your iPhone or iPad disappears if you delete the widget, delete its artifact, delete the Claude app, or switch to a new device. It is also lost whenever you sign out of Claude or your session ends, for example because it expires or because you use Log out of all devices. These rules cover custom widgets in Claude for iOS, which are in beta for Pro, Max, and Ultra plans.